A drone-photography booking app checks the sky before confirming a shoot. Its Python lookup is wrapped in an in-process tool server, and the developer wants to know what that wrapper turns into once Anthropic hosts the agent. The Claude Agent SDK version looks like this:

```python
@tool("get_weather", "Get the current weather for a city.", {"city": str})
async def get_weather(args: dict) -> dict:
    return {"content": [{"type": "text", "text": f"{args['city']}: 18°C, clear"}]}

mcp_servers = {
    "weather": create_sdk_mcp_server("weather", "1.0", tools=[get_weather])
}
```

In Claude Managed Agents (beta), the tool becomes a custom entry in the `tools` list passed to `client.beta.agents.create(...)`. The name and description carry over, and the shorthand `{"city": str}` is spelled out as JSON Schema:

```python
tools = [
    {
        "type": "custom",
        "name": "get_weather",
        "description": "Get the current weather for a city.",
        "input_schema": {
            "type": "object",
            "properties": {"city": {"type": "string"}},
            "required": ["city"],
        },
    }
]
```

That entry only describes the tool. The app still runs the function when an `agent.custom_tool_use` event arrives. On Amazon Bedrock, parts of this migration apply differently.